`ant apply`, the `ant` CLI command that creates Managed Agents resources from files and records their IDs in `claude-lock.json`, should never be run from the top-level `managed-agents/self-hosted-sandboxes/` directory of anthropics/claude-quickstarts. From that location it walks into the poller demos (`docker/`, `docker-memory/`, `archil/`, `openshell/`) and creates their resources as well. It also leaves a `claude-lock.json` at that level, and every directory below then finds that file first.